Lena writes product descriptions for a furniture shop with the Claude API. The text came out too long, so she lowered the output ceiling in her request. Now the descriptions are just as wordy but break off partway through.

The ceiling she changed is `max_tokens`, a hard cap on how many tokens the model can emit on a given turn. The API enforces it from outside, and the model doesn't see it. A lower cap therefore doesn't necessarily make the model write less; it only ends the output when the count is reached.

To get shorter descriptions, Lena should prompt for shorter answers or use structured outputs. She should set `max_tokens` high enough that real answers don't reach it, leaving it to catch replies that run on. When a response arrives with `stop_reason: "max_tokens"`, her code should treat it the way it treats an error.